**Q: As a Claude Tag admin, can I shut Claude off in Slack? One channel, or everywhere?**

You can do it per channel, per workspace, or across every channel. With the **Claude Tag Admin** permission (Enterprise plan, granted through a custom role), you turn Claude on or off for a workspace or a channel using that workspace's or channel's **Enable Claude Tag** switch. For every channel, use the **Respond in all channels** switch on the **Slack** page.

Watch for a similarly named switch that you can't change: **Enable Claude Tag in Slack** is Owner-only. If that is the one you need flipped, ask an Owner of your Claude organization.